A developer at a property management company wants an assistant that triages tenant maintenance requests. She has spent two days editing a script, rerunning it and reading the output just to see whether a reworded instruction helps, and she still isn't sure which configuration she wants.

The agent builder in the Claude Console suits this stage of the work. It is a visual interface for creating, configuring and testing Claude Managed Agents, and it lets her iterate on the configuration interactively before writing any code. She opens https://platform.claude.com/workspaces/default/agents/create/, fills in the agent's definition, tries it and adjusts it in the browser. Once the triage agent behaves properly, she runs it from her own code with the API. The builder is in beta, as is Managed Agents on the Claude API and Claude Platform on AWS.